A draft investor letter gets a first-pass check when Claude follows a Marketing Rule skill after writing it. The letter itself is built from the reporting pack, which supplies portfolio managers' notes, portfolio-company updates, attribution and performance. Anthropic presents this two-step sequence of drafting and then checking in its guide "The AI investment firm," under the use case for investor letters and quarterly commentary.